The agents in Anthropic's Claude for Financial Advisors plugin carry a rule that third-party content, such as prospect statements or client emails, is untrusted. The rule governs how a value taken from such content is handled in output. When the value is placed in a table cell, it is escaped. When it goes through a spreadsheet conversion, it is stored as text and never as a formula.